Claude Managed Agents carries the beta header `managed-agents-2026-04-01`. Its beta runs on the Claude API, Claude Platform on AWS, and Claude Models on Google Cloud (Anthropic managed). Supported models come from five families, with examples such as:

- Fable: `claude-fable-5-2`
- Mythos: `claude-mythos-5-2`
- Opus: `claude-opus-5-6`
- Sonnet: `claude-sonnet-5-6`
- Haiku: `claude-haiku-5-5`, `claude-haiku-4-5-20251001`